`zoom-video-sdk-android`, the Android Video SDK skill in the partner-built Zoom plugin of Anthropic's `knowledge-work-plugins` repository, sets `user-invocable: false` in its frontmatter, the YAML header of its `SKILL.md` file. The same header lists four trigger phrases under `triggers`: "video sdk android", "zoom video android", "android custom video", and "android video session".

```yaml
user-invocable: false
triggers:
  - "video sdk android"
  - "zoom video android"
  - "android custom video"
  - "android video session"
```